An animated Slack GIF can have an object that bounces while it rotates, or one that pulses while it slides into place. Such combinations draw on a set of eight motion ideas: shaking or vibrating, pulsing or beating like a heart, bouncing, spinning or rotating, fading in or out, sliding, zooming, and exploding into a particle burst. Anthropic lists these eight, and recommends combining them, in the slack-gif-creator skill of its anthropics/skills GitHub repository.